Marisol builds a Windows desktop app that lets a tutoring company's bot sit in on lessons. Her C++ code compiles and authentication succeeds, but the bot never appears in the call, and she wants to know how to confirm that the join step is the one breaking.

The Zoom plugin, a partner-built Claude plugin in the anthropics/knowledge-work-plugins repository, includes a troubleshooting guide for the Zoom Meeting SDK on Windows. It names two symptoms of a failed meeting join. The first is the callback `onMeetingStatusChanged()` firing with the status `MEETING_STATUS_FAILED`. The second is the message "Join meeting failed: [error code]". Either one places Marisol's problem at the join stage rather than at the build or authentication stage. Her next step is to look up the error code in the guide's table of meeting error codes, which runs from 0 to 10.